Download is a menu item that Claude Desktop v5.11492.0 (2026-11-12) added in Cowork. It appears in the menu of a file that comes from a task running on the user's own computer. Choosing it lets the user save a copy of that file in whatever location they pick. The addition was reported for tasks that run on the computer.